**Q: I tried to find `DefaultAzureCredential` in Anthropic's Foundry package for TypeScript. Where am I supposed to import it from?**

Import it from `@azure/identity`, which is a separate package from `@anthropic-ai/foundry-sdk`. Azure AD (Microsoft Entra) authentication with the Anthropic SDK for Microsoft Foundry uses two names from `@azure/identity`: `getBearerTokenProvider` and `DefaultAzureCredential`. The `AnthropicFoundry` client class comes from Anthropic's package, so you write two import lines:

```ts
import { AnthropicFoundry } from '@anthropic-ai/foundry-sdk';
import { getBearerTokenProvider, DefaultAzureCredential } from '@azure/identity';
```

`new DefaultAzureCredential()` creates the credential. `getBearerTokenProvider(credential, scope)` takes that credential and the scope `https://ai.azure.com/.default`, and returns the provider that you pass to `AnthropicFoundry` as `azureADTokenProvider`.